"Claude with Google Cloud's Vertex AI," a Claude Academy course, contains nine quizzes. Eight of them sit at the ends of the eight topic modules, one per module, with titles such as "Quiz on prompt evaluation" and "Quiz on tool use with Claude." The ninth is the final assessment quiz. The course also offers a completion badge.